**A tour of the EFS bucket on Google Cloud**

Under Enterprise Frontier Safeguards (EFS) on Claude Models on Google Cloud (Google managed), the platform owns the Cloud Storage bucket that holds retained prompts and responses. The platform is the company serving Claude to its own end customers, and EFS is in beta (Preview on Google Cloud). Three prefixes in the bucket call for a specific action.

**`slab/`** is where a platform confirms that requests reach storage. Before real traffic flows, it sends one test request and expects a new file within a few minutes:

```bash
gcloud storage ls --long --recursive gs://YOUR_BUCKET_US/slab/
```

**`review-cases/`** receives a Safety Case whenever automated review finds possible misuse. The platform has 7 calendar days to respond, after which Anthropic may take action.

**`review-responses/`** holds the platform's answers. Once it has investigated a case, the platform writes `gs://YOUR_BUCKET/review-responses/CASE_ID.json`, taking `CASE_ID` from the case's `id`. The response belongs in the bucket where the case appeared.

Each region has one bucket for the project, and all the project's end customers share it, as they share the region's encryption key if the platform created one. When either becomes unavailable, every end customer who uses it is affected and nobody else is.

A lost bucket starts two clocks. A grace period lasts up to 24 hours, and after it the affected end customers' requests to the models that EFS covers are refused. Any record that can't be written within 72 hours is lost. The platform should restore access and tell its Anthropic account team right away.